# How to fix startup errors in the TypeScript Agent SDK

The TypeScript Claude Agent SDK, published as `@anthropic-ai/claude-agent-sdk`, finds the Claude Code CLI either in its bundled platform package or at the location given in the `pathToClaudeCodeExecutable` option. When it can't start, match the message to one of the procedures below.

## `Native CLI binary for <platform>-<arch> not found`

1. Check how the application was built. A single-file executable produced with `bun build --compile` shows this message for a different reason and needs a different fix, so the next steps don't apply to it.
2. Otherwise, the bundled platform package is absent. The most common cause is an install that skipped optional dependencies.
3. Reinstall `@anthropic-ai/claude-agent-sdk` without skipping optional dependencies.
4. Alternatively, set `pathToClaudeCodeExecutable` to a native install of Claude Code.

## A message that includes a path

Two wordings describe the same situation:

```
Claude Code native binary not found at <path>
Claude Code executable not found at <path>. Is options.pathToClaudeCodeExecutable set?
```

1. Read the path out of the message. It is the location the SDK resolved.
2. Check that a file exists there.
3. Check that the process running your application is able to access it. An existing file that the process can't access triggers these messages just as a missing one does.

## `option can't be sent to Claude Code`

This one isn't about locating the binary. The message identifies an option by name, and the remedy is to fix that option in the `Options` you pass to the SDK.